"Before Upgrading" is a four-step list in the SDK Upgrade Guide of the partner-built Zoom plugin, kept in Anthropic's knowledge-work-plugins repository. Ahead of moving a Zoom Meeting SDK or Video SDK project to a new version, a developer should first read the changelog for the target version, then note its breaking changes and deprecations, then test in a development environment, and finally plan the migration for any deprecated APIs.